**How to describe the sandbox in prompts for Claude's code execution tool**

When an application gives Claude the code execution tool, its prompts should ask only for work that the container can do. This how-to collects the fixed facts and turns them into prompt text.

**1. State the machine.** Code runs on Python 3.11 in a Linux-based container on x86_64 (AMD64). It has 1 CPU, 5 GiB of RAM and 5 GiB of workspace storage.

**2. State the network rule.** Internet access is completely disabled for security, and no outbound requests are allowed. The container is fully isolated from the host and from other containers, and file access is limited to the workspace directory.

**3. Name the libraries.** Being offline, Claude cannot download or install packages at runtime. The pre-installed set includes pandas, numpy, scipy, scikit-learn and statsmodels for data science, matplotlib and seaborn for visualization, sympy and mpmath for math, and the utilities tqdm, python-dateutil, pytz and joblib.

**4. Name the shell tools.** The container includes command-line programs such as unzip, unrar, 7zip, bc, rg (ripgrep), fd and sqlite.

A prompt for a sales forecasting task might then read:

```text
Use the code execution tool. The environment is Python 3.11 with 1 CPU
and 5 GiB of RAM, and it has no internet access, so do not try to install
packages. Unpack the archive with unzip, load the data with pandas, fit
the model with statsmodels, and draw the chart with matplotlib.
```

A request such as "fetch today's exchange rates with a script" cannot succeed inside the container, because the script's outbound connection is not allowed.